**Decision Guide: Matching a Team's Question to Anthropic's Legacy Code Webinar**

Anthropic's webinar "Modernizing Legacy Code with Claude Code" covers several topics. A team weighing whether to watch can start from the question it needs answered.

**If the program has stalled, or might.** Anthropic claims that most modernization programs stall before the replacement system ships. It points to poor documentation, the departure of the original authors, and the possibility that working out what legacy code does costs more than a rewrite. The company says agents change this, and the webinar examines both why programs fail and what shifts once agents are doing the work.

**If the task is leaving COBOL.** One of the demos shows Claude Code carrying out a COBOL-to-Java migration on a real codebase.

**If the task is a Java version upgrade.** Another demo takes a codebase from Java 8 to Java 17. Its size, roughly 500,000 lines, gives a team a point of comparison with its own code.

**If the team wants to learn from other organizations.** The presenters share lessons drawn from real-world enterprise modernization programs. Programs in regulated industries are among those that the lessons come from.

**If the team is ready to try it.** The webinar explains the workings of the code modernization plugin, then covers installing the plugin and running it against the viewer's own codebase.